**Q: I write a brief for every product launch and it's slow going. What do the product marketers at Anthropic use for that, and does it actually save them time?**

They use Skills and Projects. Anthropic reported in its January 26, 2026 article on how its marketers build with Claude that its Product Marketing team used Skills and Projects to create launch briefs. By Anthropic's account, this saved 5-10 hours per launch, so the saving is counted for each launch and stated as a range. Product Marketing was one of five Anthropic marketing teams whose results were listed in that article, whose main subject was growth marketer Austin Lau's Claude Code workflows.